**Getting tool calls that conform to your schema**

Code that runs a client tool depends on inputs shaped the way its `input_schema` describes, with required parameters present. A Claude API developer who finds calls that break the schema can turn on a feature that makes them match. The match applies to each completed call. The feature is called strict tool use, and it is enabled by adding `"strict": true` to the tool's definition in the `tools` parameter of the request.